**Which scheduled tasks come back when I resume a Claude Code session?**

With `claude --resume` or `claude --continue`, Claude Code restores the session-scoped tasks that were scheduled with the `CronCreate` tool. Two kinds are left out: recurring tasks that have expired and one-shot tasks whose time has already passed.

How you exited matters as well. If you leave between turns by choosing `Exit and stop tasks`, you lose your session-scoped tasks.

To restart a self-paced loop (a `/loop` where Claude picks the interval each iteration) or any other loop you lost, run your earlier `/loop` command again after resuming, for example `/loop check the deploy`.